Sponsorship of a Model Context Protocol (MCP) Specification Enhancement Proposal (SEP) comes from one of two groups. The first is the working group whose scope the SEP falls in, which approves the proposal through its own decision-making process. The second is the Core Maintainers, a path that is the exception. Whichever group sponsors the SEP, it goes through the same review and has to meet the same acceptance requirements.